Agent Proxy, which applies Claude Tag domain entries (a Bundle's allow and block rules) in Anthropic-hosted environments, looks at the host when neither an entry nor a credential matches a request. If an allow entry at any precedence level limits that host to some methods or paths, the request is refused. An entry for `*` does not count toward this rule, and neither does one limited only by port. For every other host, the environment's network access setting must allow the request for it to go through. The Claude Tag API is in beta for Claude Enterprise organizations only.